**Having Claude run and click through the app it just wrote**

A developer who wants Claude to do more than write Swift code can also have it compile the app, start it, press each button, and capture a screenshot, all without leaving the conversation. Claude sees the macOS screen and operates apps by clicking and typing, as a person would. In the Claude Code CLI, this capability is called computer use. Pro, Max, and Ultra subscribers can use it, and Team and Enterprise plans have it as a public beta. It works in interactive sessions on macOS 14 or newer.